A greenhouse-automation vendor masks secrets in its request logs, but its filter only knows the `x-api-key` header. After an SDK upgrade, a developer sees that header vanish from calls that manage the company's Anthropic organization, and wonders where the key went.

It moved to another accepted header. The Admin API takes an API key in either of these forms:

```
x-api-key: sk-ant-admin...
authorization: Bearer sk-ant-admin...
```

SDK and `ant` CLI releases that send API version `2026-10-21` use the second form for API keys. An OAuth token with the `org:admin` scope always travels as `authorization: Bearer`, so on those releases that header can hold either kind of credential.

The log filter should therefore mask `authorization` as well as `x-api-key`. Hand-written HTTP calls that still put the API key in `x-api-key` need no change, because the API accepts both placements.